A developer who maintains a tide-and-surf forecast app knows that her data provider is switching interfaces soon. To save a later edit, she drafts one instruction for Claude that covers both sides of the cutover date.

That instruction lives in an Agent Skill on Claude Platform, where a `SKILL.md` file holds guidance that Claude reads once the Skill becomes relevant. Skills should not contain time-sensitive information that will become outdated, and her draft has exactly the shape to avoid:

```markdown
If you're doing this before August 2025, use the old API.
After August 2025, use the new API.
```

Text like this will become wrong as the calendar moves on. The better approach states the method that applies now, without a date condition, under a "Current method" heading. Anything worth remembering about the earlier interface goes in a separate "Old patterns" section.